"Latest assistant message" is the phrase in the Claude API's 400 error about modified thinking blocks, and it shouldn't be read literally:

```text
messages.{i}.content.{j}: `thinking` or `redacted_thinking` blocks in the latest assistant message cannot be modified. These blocks must remain as they were in the original response.
```

The block that was edited, reordered or dropped can sit in any assistant turn of the conversation. A search for the cause has to cover earlier turns as well.